**When the token is obtained in a macOS Video SDK join**

Because the join call in the Zoom plugin's macOS Video SDK example takes a token as an argument, the token has to be in hand before joining. The example gets it at the very start, ahead of even SDK initialization, by passing along the same session name and user name that the function received. The line that does this awaits `fetchVideoToken` on `tokenService`:

```swift
let token = try await tokenService.fetchVideoToken(sessionName: sessionName, userName: userName)
```